**Q: So the cold-start interview picks the right supervision model for my clinic and gets the students up to speed too, right?**

It does neither. In the legal-clinic plugin of Anthropic's claude-for-legal repository, the cold-start-interview skill is the supervising professor's one-time setup. Making supervision decisions is outside its scope: the supervision style (formal review queue, configurable flags or lighter-touch) is the professor's call, and the interview "just asks and records." Onboarding students is also outside its scope. That job belongs to a separate command, `/ramp`, which students run to get onboarded and which reads from the clinic context the interview sets up.